A solo marketer at a dental supply distributor has received advice before that amounted to a bare list: "try email, try ads." She has limited hours and needs to know why each option is worth doing and how much work it takes.

The campaign-plan skill in Anthropic's Marketing plugin asks for more than channel names. In the Channel Strategy section of its brief, it tells Claude to recommend channels based on audience and goal, and to include four things for each one. First is why the channel fits the audience and objective. Second are content format recommendations. Third is an estimated effort level, rated low, medium, or high. Fourth is a budget allocation suggestion, included only if a budget was provided.

She can compare the effort ratings against her available time, and she should give a budget range if she wants spending suggestions per channel.